**We upgraded to Claude Enterprise, so Inference hooks should be active already, right? Our scanner endpoint is deployed and waiting.**

Being on Claude Enterprise makes you eligible, but the feature still has to be configured. One step is allowing Inference hooks for your organization. Alongside it, you set up your AI security server, the HTTPS service that Anthropic calls for an allow or deny verdict before inference runs, so deploying the endpoint isn't enough by itself. Configuration also covers testing that server, choosing what to check and how failures are handled, and enforcing verdicts. The person doing this needs the `organization:manage` permission in claude.ai, and only the Owner and Primary owner roles have it.